Moving a shell-enabled agent from Python to Go means replacing a literal with a typed union. In Python, as in TypeScript, Ruby and cURL, the Claude API's bash tool is just the plain object `{"type": "bash_20250124", "name": "bash"}`. The Go SDK expresses the identical schema-less tool through two types, with the word order differing between the field name and the parameter type: `anthropic.ToolUnionParam{OfBashTool20250124: &anthropic.ToolBash20250124Param{}}`.